**Keeping the agent that browses apart from the agent that edits**

If you would prefer that no single agent both opens webpages and modifies your data, assign those jobs to different agents. Within one multiagent session on Claude Managed Agents (beta), a fetcher handles web reading, a writer handles changes to files or records, and a lead agent gives each of them its task. This three-agent arrangement is called splitting reading from acting. It does not isolate files or vault credentials, which agents in the same session share. Stronger separation takes two sessions with their own environments and vaults.